**Brendan MacLean and onboarding Claude Code at MacCoss Lab**

Brendan MacLean is a Claude Developer Ambassador, and his lab, MacCoss Lab, is part of Anthropic's Claude for Open Source program. The lab has a methodology for onboarding new developers to its 700,000-line codebase, and MacLean applied that same methodology to Claude Code. The account of how he did it is titled "Onboarding Claude Code like a new developer: Lessons from 17 years of development."